**Which piece gets created first?**

A developer at a craft brewery wants Claude to reconcile keg-delivery spreadsheets and is unsure where a run begins. With Claude Managed Agents in Python, it takes three calls on the `anthropic` client. One creates the environment, one creates the agent (the object holding model, system prompt and tools), and one creates the session that joins them.

```python
import anthropic

client = anthropic.Anthropic()

environment = client.beta.environments.create(
    name="keg-env",
    config={
        "type": "cloud",
        "networking": {"type": "limited", "allow_package_managers": True, "allow_mcp_servers": True},
    },
)
agent = client.beta.agents.create(
    name="Keg Reconciler",
    model="claude-opus-5-6",
    tools=[{
        "type": "agent_toolset_20260401",
        "default_config": {"enabled": True, "permission_policy": {"type": "auto"}},
        "configs": [
            {"name": "web_fetch", "enabled": False},
            {"name": "web_search", "enabled": False},
        ],
    }],
)
session = client.beta.sessions.create(
    agent={"type": "agent", "id": agent.id, "version": agent.version},
    environment_id=environment.id,
    async_tools={"type": "enabled"},
)
```

The session comes last because it needs an agent that already exists. In production, agent creation belongs in setup code rather than the request path.